**Q: Since the Zoho Books plugin is listed in the Claude marketplace, Anthropic has confirmed that its tools work properly and will stay the same, hasn't it?**

No. The Claude marketplace listing for the Zoho Books plugin carries this warning: "Only use plugins from developers you trust. Anthropic does not control which tools developers make available and cannot verify that they will work as intended or that they won't change." Three limits are stated there. Developers, rather than Anthropic, decide which tools are offered; Anthropic cannot verify that the tools work as intended; and it cannot verify that they will remain unchanged. The warning applies to a plugin whose tools include deletions such as `delete_contact` and `delete_customer_payment`.